A consultant setting up books for a client's new subsidiary wonders how far an AI assistant can be pushed with accounting software. Could it copy everything from one company file into another, or is that beyond what such a tool handles?

The author of the Meridian Connector for QuickBooks listing on the Claude marketplace reported trying exactly that. They called it the craziest use case they tried: "Clone the contents of QBO A into QBO B", where QBO stands for QuickBooks Online. By their account, it worked. The plugin can connect several QuickBooks Online companies to one agent, with read-only or read-write access chosen for each. The cloning result is the author's report of their own attempt, and the consultant should treat it as that person's claim.